Adding a callback address after launch costs more than adding it beforehand in a Sign in with Claude OAuth app (beta). On a live app, the new address needs a domain that you've proven and starts another Anthropic review, except where the domain rules grant an exemption, as they do for `localhost`. So if your product and your connector return users to different addresses, enter both before publishing, and settle the homepage hostname too. The Claude Console calls each such address a redirect URI.